**Full-text search misses text that a connector fetched**

*I index local session transcripts from the Claude Compliance API. A phrase I know came through a connector has zero hits, though the call itself is there.*

Check whether that connector text was kept in a file. In that case the local session messages endpoint (Claude Enterprise only) doesn't return the text alongside the connector call. On the request side, the call's `input` holds only a reference to the file. On the response side, a saved result gives just the file's path and a short preview.

An index built on those blocks will match the path or words within the preview, but not the rest of the file. A missing hit there doesn't show that the text never passed through the connector.